A backend developer named Tobias is writing a morning inbox report for the email-agent demo in Anthropic's claude-agent-sdk-demos repository, and he keeps looking for the field where "9am" goes. His script is a listener, a TypeScript file that exports a `config` and a `handler`. Its `ListenerConfig` holds `id`, `name`, an optional `description`, `enabled` and `event`, and none of these sets a time. For a listener with `event: "scheduled_time"`, the schedule belongs in the scheduler configuration, written as a cron expression. The demo's `daily_summary` example uses `"0 9 * * *"` to run at 9am and mentions it in the listener file only as a comment. Tobias keeps his config as below and enters the expression in the scheduler configuration.

```typescript
export const config: ListenerConfig = {
  id: "daily_summary",
  name: "Daily Email Summary",
  enabled: true,
  event: "scheduled_time"
  // Schedule with cron: "0 9 * * *" in scheduler configuration
};
```